A quiz app's system prompt might list the answers and tell Claude not to reveal them. On Claude Sonnet 5.6 and Claude Opus 5.6, the default summarization prompt says to omit such values, to retain the rule guarding each one, and that content the user shared may be included. Those directions disappear once the developer supplies a different prompt, so the developer should write them in again. The field that causes the replacement is `instructions` on the `compact_20260112` edit (beta threshold compaction, Claude Messages API). Confidential values may still reach the summary, which should stay hidden from end users.